Halfway through an afternoon of debugging a mobile game, Diego suspects his Claude Code session is filling up much faster than it should. He has been guessing at the cause, turning things off one at a time and restarting to see whether anything improves.

The `/context` command gives him a more direct answer. Claude Code 2.1.74, released on March 12, 2026, added actionable suggestions to it. The command identifies tools that take up a lot of context, flags memory bloat, raises capacity warnings, and pairs these findings with specific optimization tips. Diego types it at the prompt inside his session:

```
/context
```

He can then act on the tips instead of guessing. If his installation might predate the change, `claude --version` shows which version he runs.